When a commercial prep course's pacing does not fit a law student's life, the student can drop that course's calendar altogether and have a complete plan built instead. The `/law-student:study-plan` skill, part of Anthropic's claude-for-legal repository, then sets out all of it: the subjects, the hours, the phases and the schedule. The skill calls this choice replace mode, the alternative to supplement mode.